# Four Misconceptions About Managed Agents Memory

Memory stores are a public beta feature of Claude Managed Agents. A store is a workspace-scoped set of small text documents that persists across sessions and is attached when a session is created.

**"The agent needs a special tool to save and recall memories."**
There are no dedicated memory tools. A store shows up in the session container as a directory, `/mnt/memory/<store-name>/`, and the agent works in it with `bash`, `read`, `write`, `edit`, `glob` and `grep`. The directory is a FUSE mount on cloud sandboxes and a synced local copy on self-hosted ones.

**"My prompt has to announce where the memory lives."**
The platform does this automatically. Each attached store gets a short entry in the system prompt that states its name, path, access level and any `instructions` supplied at attachment.

**"A session has exactly one memory, so each customer needs a separate agent."**
A session can carry up to 8 stores, and no more. Multiple stores suit slices of memory with different owners or lifecycles. A single agent config can be shared while each end-user, team or project has its own store, and a read-only reference store can sit beside a read-write per-user store.

**"Any self-hosted worker will mount the store."**
Only the SDK worker does. `EnvironmentWorker`, offered in Python, TypeScript and Go, downloads each attached store and keeps it in sync. A session served by the `ant` CLI worker gets no mounted store. Memory stores are also unavailable on self-hosted environments on Claude Platform on AWS or Claude Models on Google Cloud (Anthropic managed).